Counting the fetches in a Claude API request that includes the web fetch tool takes one lookup in the response. The `usage` object, which also holds `input_tokens` and `output_tokens`, contains a nested `server_tool_use` object with the tally. A response with a single fetch shows `"server_tool_use": {"web_fetch_requests": 1}`, so the full path to read is `usage.server_tool_use.web_fetch_requests`.